**`claude stop <id>`**

`claude stop <id>` is the Claude Code CLI command that stops a background session, one of the parallel sessions that agent view (`claude agents`) monitors and dispatches. The argument is the session's ID:

```
claude stop 7c5dcf5d
```

Claude Code also accepts `claude kill` for this command. A stopped background session can be restarted later with `claude respawn <id>`.